**Getting a file from disk into a request**

Tomasz maintains a script for a bicycle repair shop. The manufacturer's service manual sits on his laptop as a PDF, and he has been copying paragraphs out of it by hand whenever he wants Claude to answer a question about it.

The Claude API accepts the PDF itself inside a document block, a piece of message content that carries a file. The block needs the file's bytes as a base64 string. In Python, he opens the file in binary mode with `"rb"`, encodes the bytes with `base64.b64encode`, and calls `.decode()` to turn the result into a string:

```python
import base64

pdf_path = "data/service-manual.pdf"
with open(pdf_path, "rb") as f:
    pdf_data = base64.b64encode(f.read()).decode()

document = {
    "type": "document",
    "source": {"type": "base64", "media_type": "application/pdf", "data": pdf_data},
    "title": "Service Manual",
    "citations": {"enabled": True},
}
```

The string `pdf_data` goes in the `data` field, next to the media type `application/pdf`.